**Unfiltered agents where a single field was expected**

A developer lists agents (a beta Claude API resource) with the `ant` CLI, asks for one field, and sees complete agent objects with no error:

```bash
ant beta:agents list --transform nmae --format jsonl
```

The misspelled `nmae` matches nothing. For list items and stream items, that is how an unmatched `--transform` GJSON path behaves: the whole item prints and the command does not fail. Exit code 1 appears only when the path runs against a response body, which happens for single-resource commands and for a list run with `--format raw`.